Redirecting Anthropic's call to another URL does not produce a verdict in Inference hooks, a feature limited to Claude Enterprise organizations. Neither does answering too late, being unreachable, sending any other non-200 status, or returning a body that is too large or unparseable. In each case the AI security server has not denied anything, and the organization's failure handling setting chooses between blocking the request or file and letting it through uninspected. The term for this whole group of outcomes is webhook failure.